**Plugins that appear, change or vanish between Code sessions**

In Claude Desktop on third-party (3P), a user may start a Code session and find new hooks and MCP servers running, an extra plugin installed, or a plugin gone together with its saved options and data folder. Claude Code's automatic plugin updates account for all three. A new version's hooks and servers are running no later than the start of the next Code session. Extra plugins are dependencies that the updated version needs and that were missing. A vanished plugin can be one that its marketplace stopped listing and had Claude Code uninstall.